**Building the model value for a `bedrock-runtime` call**

Start with the base Bedrock model ID of the Claude model you want, such as `anthropic.claude-opus-5-5` for Claude Opus 5.5. Pick a prefix that the model supports from `global`, `us`, `eu`, `jp` or `au`; this choice tells AWS where to route the request using cross-region inference (CRIS). Join prefix and base ID with a period:

```text
eu.anthropic.claude-opus-5-5
```

The joined string is what you pass to call the model on Amazon Bedrock's `bedrock-runtime` endpoint, and it is called the inference profile ID.